`version` belongs only in the root module's `required_providers` entry for the Anthropic Terraform provider (beta). Every other module that uses the provider repeats the entry with the source address alone:

```hcl
terraform {
  required_providers {
    anthropic = {
      source = "anthropics/anthropic"
    }
  }
}
```

A module that lacks this entry causes `terraform init` to try `hashicorp/anthropic` instead, and the command stops.